CLAUDE_CODE_DISABLE_MCP_TASK_BACKGROUND is a Claude Code setting that makes Claude wait for an MCP task instead of having it moved to the background. An MCP task is a tool call that an MCP server runs as a task. The setting was named in Anthropic's Nov 6, 2026 announcement of the MCP tasks public beta.

```
CLAUDE_CODE_DISABLE_MCP_TASK_BACKGROUND
```